"Water advice safe for species (0-1, judged)" is how the developer of a Claude-powered aquarium care helper titled one score, hoping teammates would need no further explanation. On screen, the name ends early with three dots.

The full viewer for evals in the `/claude-api build-eval` layout has a legend of limited width, and it truncates long names with an ellipsis. Each metric's `label`, declared under `metrics` in `.claude/hillclimb/<flow>/_state.json`, should be 14 characters or fewer. A label such as `Water safety`, at 12 characters, fits.

The detail that was packed into the name belongs in `metrics.md`, which is the place for qualifiers, units and definitions. For this metric, that means the 0-to-1 scale, the fact that a model judge assigns it, and what counts as safe for a species.